**Persisting the code-execution container in a Messages API loop**

The `container` value on a Messages API response identifies the sandbox in which the code execution server tool ran Claude's code. An agentic search loop that calls the API many times for one question copies the container's ID into its next request, so sandbox state survives from turn to turn. The Claude Cookbook's Python harness (`anthropic >= 0.111.0`, beta Messages endpoint) does this after every response and checks first that a container was returned:

```python
with client.beta.messages.stream(**request) as stream:
    response = stream.get_final_message()

if getattr(response, "container", None) is not None:
    request["container"] = response.container.id
```